# How to bring a use case to the MCP Tool Annotations Interest Group

Authors of Model Context Protocol (MCP) servers, authors of MCP clients and people building host applications are the three audiences whose real-world use cases the Tool Annotations Interest Group collects. The steps below are one practical way to contribute, based on the group as chartered on 2026-04-20.

1. **Compare your need with the existing annotations.** At the charter date, MCP's tool annotations were `readOnlyHint`, `destructiveHint`, `idempotentHint` and `openWorldHint`. The group evaluates whether those four are adequate for server and client authors, so say which of them you rely on and where they fall short.

2. **Describe what actually happens in your server, client or host.** The group gathers use cases in order to ground annotation decisions in practical needs.

3. **Go to the group's Discord channel.** It is named #tool-annotations-ig. The initial facilitators are Sam Morrow (GitHub) and Robert Reichel (OpenAI). The charter left the frequency and duration of the group's discussion meeting to be determined.

4. **Know what the group produces.** It writes problem statements and recommendations about the design, coherence and prioritization of annotations. Those go to Working Groups or to the authors of SEPs, the proposals through which the MCP specification changes.

5. **Keep implementation requests in proportion.** Building SDK features or reference implementations is listed as out of scope, because it is not what the group is primarily for. Such work may still be explored in the experimental repository at `github.com/modelcontextprotocol/experimental-ext-tool-annotations`.